Kwame needs to write down the mission, scope and leadership of a Model Context Protocol (MCP) group. His workaround so far is borrowing another group's document and guessing which headings are required and which were that group's own additions.

A copyable charter template exists for this purpose. It is Part 2 of SEP-2149 (created 2025-01-15, status Final), and it defines the structure that each Working Group or Interest Group uses for its charter. The SEP's reference implementation placed it here:

```
docs/community/charter-template.mdx
```

The template is linked from the Working and Interest Groups page on modelcontextprotocol.io, which holds the governance rules. Both pages were added to `docs/docs.json` under the Community → Governance navigation group.

Kwame can follow the link from the Working and Interest Groups page, copy the template and fill it in. These locations describe the implementation as SEP-2149 recorded it at acceptance.